The booking app of a self-service laundromat should let Claude total the minutes of a wash and a dry. Its developer described an addition function in Go, put that value straight into the request's list of tools, and got a type mismatch from the compiler.

In a manual tool loop with the Claude Go SDK, a custom tool is an `anthropic.ToolParam`, but the `Tools` field of `anthropic.MessageNewParams` takes `ToolUnionParam` values. The bare struct has to be wrapped, with a pointer to it in `OfTool`:

```go
tools := []anthropic.ToolUnionParam{{OfTool: &addTool}}

resp, err := client.Messages.New(context.Background(), anthropic.MessageNewParams{
    Model:     "claude-opus-5-6",
    MaxTokens: 16000,
    Messages:  messages,
    Tools:     tools,
})
```

Here `addTool` is the `ToolParam` holding the tool's name, description and input schema. The `&` matters, because `OfTool` receives a pointer.